**Q: Given how strict the neutrality policy is in Anthropic's small-business plugin, I take it vendor names are banned from docs and examples?**

They aren't banned. The connector-neutrality rule allows two uses. Vendor-specific technical notes are fine: `shared/quickbooks-report-traps.md` documents real behaviour of one connector, which counts as a gotcha rather than a preference. Such files are kept, labelled as connector-specific, and joined by sibling files for other connectors as their traps are found. Worked examples may also name a vendor, since an example has to run on something. QuickBooks can appear in a transcript as the owner's tool in use, but advice such as "let's connect QuickBooks first" is not allowed, because examples never show a tool being chosen for the owner.